**Q: My understanding is that a Server-to-Server OAuth app is fine for the Zoom plugin's meeting-details-with-events pattern, as long as my webhook receiver is on HTTPS. Correct?**

That's correct, with two more items to cover. The "Meeting Details with Event Subscription" guide in the partner-built Zoom plugin (`anthropics/knowledge-work-plugins`) lists these prerequisites:

- A Zoom app with either OAuth or Server-to-Server OAuth.
- The `meeting:read` scope, which is for the REST API.
- Event subscriptions configured for meeting events.
- An HTTPS endpoint for receiving webhooks.

Your app type and HTTPS receiver satisfy the first and last. You still need `meeting:read` and the subscriptions in place. For scope validation and permission checking, the guide points to the plugin's Authorization Patterns reference.